**Q: How do I get my CSVs and my repo in front of a Claude Managed Agents agent? I keep searching for "attachments" and finding nothing.**

The term to search for is resources. In Claude Managed Agents (beta), uploaded files and attached repositories both reach the agent as resources, so your CSVs and your code repository go through that mechanism.

The same idea covers persistent memory. A memory store, which keeps an agent's memory across sessions, is attached as a session resource of type `memory_store`. Session Resources are enabled by the `managed-agents-2026-04-01` beta header, and attaching a memory store is a session call that uses this header too. The Files API is out of beta and needs no beta header, except when you filter `files.list` by `scope_id`, which requires `managed-agents-2026-04-01`.